If an agent's destinations are known beforehand, say a single API at `api.example.com`, its Claude Managed Agents (beta) cloud environment should name them and permit no more than the agent needs. The list then deserves a regular audit. Only an agent that must reach sites which cannot be listed up front is a case for `unrestricted` networking, and its risks need review first. Otherwise the mode is `limited`, with an explicit `allowed_hosts` list.